**Bito and Its Choice of Claude: A Textbook Passage**

Bito is a company that builds AI agents for software development on top of Claude, Anthropic's family of large language models. According to Anthropic's Claude Platform case study on Bito, more than 100,000 developers around the world use these agents to write, review and ship code.

The company launched its AI-powered developer agents in 2023. Amar Goel, Bito's CEO and Co-Founder, described the founding aim this way: "When we started building Bito, our main objective was to seamlessly integrate AI into software developers' everyday workflows, increasing productivity and efficiency in writing excellent, clean code."

Bito evaluated various AI models before settling on Claude. Goel gave two reasons for the choice, Claude's "superior understanding of complex technical queries and safe handling of sensitive data," and he added that "its ability to understand and generate executable code set it apart from other LLMs."

Anthropic's case study grouped the match between Claude and Bito's requirements into three capabilities. The first was reasoning, which gives agentic capabilities to Bito Wingman, the company's coding agent. The second was context management, the handling of information across large codebases and files that depend on one another. The third was an approach to data protection under which no customer code is stored and no customer code is used for training models.

These reasons line up with the problem Bito had set itself, which was to give developers real-time contextual support for code generation, error handling and architectural advice while keeping security standards high.